**Why "never" rules shouldn't depend on a classifier**

An action that must never happen needs a control that works the same way every time, which in Claude Code means a deny rule or a hook. Deny rules, for example, hold in every permission mode. Relying on a model's judgment of risk is weaker for three reasons: the judgment can be mistaken, its sense of what is risky is adjustable, and an organization may switch it off altogether. All three describe auto mode, the classifier model that evaluates Claude's actions.